**`test-bash.md`: sample command for bash execution**

`test-bash.md` is a sample Claude Code slash command that the command-development skill's testing-strategies reference (plugin-dev plugin) creates to exercise inline bash execution. Its `allowed-tools` frontmatter permits `echo` and `date`, and its body calls each of them with the !` syntax. After running `/test-bash`, the tester checks that the date appears correctly, that the echo output appears, and that the debug logs contain no errors.

```bash
cat > .claude/commands/test-bash.md << 'EOF'
---
description: Test bash execution
allowed-tools: Bash(echo:*), Bash(date:*)
---

Current date: !`date`
Test output: !`echo "Hello from bash"`

Analysis of output above...
EOF
```